**Q: My Cowork scheduled task fires right as my laptop wakes up, when the VPN hasn't reconnected yet. I assumed a run that can't get through to the model is simply lost. Do I have to rerun it by hand?**

Not on a version with automatic re-runs. Claude Desktop v1.46388.1 (2026-09-04) added them for a Cowork scheduled task that could not reach the model at all. The re-runs come after 5, 15, and 30 minutes. A computer that has just woken behind a VPN, as in your case, was the example given for the feature.

The condition matters: these re-runs were added for tasks that could not reach the model at all.